# Code review: firewall rules for an EKS sandbox node group

The change adds a boot script to the launch template of an EKS node group that runs Claude Managed Agents self-hosted sandboxes (Helm chart `cma-sandboxes`, AWS VPC CNI). Its goal is to stop sandboxes from reaching the kubelet, sshd and DaemonSet node agents, which NetworkPolicy cannot do. The submitted script:

```sh
iptables -w -I INPUT 1 -i eni+ -m conntrack --ctstate NEW -j DROP
```

**Comment 1: a rule is missing.** The `INPUT` rule drops connections that end at the node once kube-proxy has rewritten their destination. Its partner in mangle `PREROUTING` drops connections a pod opens to an address its node holds, including node ports of NodePort and LoadBalancer Services. Neither rule interferes with the node's probes of its pods.

**Comment 2: add IPv6.** Pod interfaces have link-local IPv6 addresses, so the `ip6tables` pair is needed on an IPv4 cluster too:

```sh
for tables in iptables ip6tables; do
  $tables -w -t mangle -I PREROUTING 1 -i eni+ -m addrtype --dst-type LOCAL -m conntrack --ctstate NEW -j DROP
  $tables -w -I INPUT 1 -i eni+ -m conntrack --ctstate NEW -j DROP
done
```

**Comment 3: ordering.** Run this at every boot before the kubelet starts, for example from a systemd unit that the user data installs, and make the kubelet's start depend on that unit. A node without the rules then runs no sandbox.

**Comment 4: prefix.** `eni+` is right for the AWS VPC CNI, where it matches the host side of each pod interface. Another plugin uses another prefix, which `ip link` on a node shows.

**Comment 5: exceptions.** If the cluster uses NodeLocal DNSCache or kube-proxy in IPVS mode, `-j ACCEPT` rules go ahead of both drops. Each names one address, one protocol and one port, since accepting a whole address opens the kubelet too.